The `telemetry` mod of Claude Code, a plugin shipped inside the CLI, obtains session information by calling these members on the `$` interface: `session.authorize`, `session.identity`, `session.id`, `session.model`, `session.surfaces`, `session.cwd`, `session.repo`, `session.version` and `session.machine`. From `session.identity` it reads the `kind` and nothing else. The `session.machine` call provides the system, the kernel and the hardware, along with which package managers and runtimes are on the PATH.